**What happens when a Claude artifact setting is switched off**

Admins on Claude Team and Enterprise plans often need to know two things before turning off an artifact setting: how it affects work in progress, and what survives. Three settings show the range of answers.

Artifact presence shows users who else in the organization has an artifact open. Turning it off takes effect in two stages. New page loads are affected immediately, while browser tabs that were already open catch up within an hour.

The settings for installing artifacts as apps, a beta feature, act on running software. When one is turned off, open apps close and the programs they started stop, apart from certain documented limits. Nothing is uninstalled. The installed apps remain, the permissions people granted remain, and both work again if the setting is turned back on.

Email invitations outside your organization, which lets users invite specific outside people to an artifact, reaches beyond the organization's own members. Switching it off blocks already invited people until it is switched on again, without deleting invitations they accepted. For a doc made with Claude Docs, the block covers more than the person. An invited person can ask their own Claude to work on the doc within the access they were given. What that Claude reads becomes part of a chat in the invited person's account, and Claude may save short facts from it to their memory. No separate setting governs this, so turning off email invitations is what stops both the person and their Claude from opening the doc.